When a new rule deals with transparency, impact assessments or governance for automated decision-making, it counts as an AI-specific regime. One aimed at an area like health, finance, children, education or employment is a sector-specific overlay, while one that broadly covers how personal data is handled in a jurisdiction is a baseline data-protection or privacy law. Those descriptions belong to the categories in reg-gap-analysis, the regulation-to-policy gap skill of the privacy-legal plugin in Anthropic's claude-for-legal repository.